Claude's text editor tool, which lets Claude view and modify text files through the Messages API, suits four typical kinds of work. In code debugging, Claude identifies and fixes bugs ranging from syntax errors to logic issues. In refactoring, it makes targeted edits to improve structure, readability and performance. For documentation generation, it adds docstrings, comments or README files. For test creation, it writes unit tests based on its analysis of the implementation.